# Questions about what MCP Streamable HTTP dropped in revision 2026-07-28

**Does the Model Context Protocol (MCP) Streamable HTTP transport still have sessions?**
Not in revision 2026-07-28. Under versions `2025-03-26` through `2025-11-25`, a server could hand out a session in the `Mcp-Session-Id` header, and HTTP DELETE terminated it. A server supporting only 2026-07-28 SHOULD disregard that header when an older client sends it, and it neither creates nor echoes session IDs.

**Can a client open a GET stream to hear from the server?**
The earlier versions let clients open a standalone Server-Sent Events (SSE) stream with GET to receive server-initiated messages, and let servers send JSON-RPC requests over SSE streams. Neither exists in 2026-07-28. A server limited to this revision SHOULD return `405 Method Not Allowed` for GET, and for DELETE, on the MCP endpoint.

**Can a dropped stream be resumed?**
No. Resumption through `Last-Event-ID` belonged to the earlier versions. A 2026-07-28-only server SHOULD ignore that header.

**Are those earlier versions the same thing as HTTP+SSE?**
They are separate. Versions `2025-03-26` through `2025-11-25` used Streamable HTTP in an older shape, while HTTP+SSE is the transport from protocol version 2024-11-05 that Streamable HTTP replaced.

**Is HTTP+SSE still an option?**
It has been deprecated since protocol version `2025-03-26`, holds Deprecated status under the feature lifecycle policy (SEP-2596), and is eligible for removal in a later revision. New implementations SHOULD NOT take it up, and those already using it SHOULD move to Streamable HTTP.